**Q: I come back from a few days off and there's so much to catch up on across all our tools. Can Claude's Enterprise Search plugin give me a recap, or does it only answer questions I think to ask?**

It can give you a recap through its `/digest` command. The Enterprise Search plugin, listed in the Claude marketplace, uses `/digest` to generate activity summaries on a daily or weekly basis. The summaries are grouped by topic, and action items and decisions are highlighted within them. When you do have a specific question, the separate `/search` command queries across all of your connected sources at once.